# Glossary: threads in a Managed Agents session with an advisor

These terms apply to multiagent orchestration in Claude Managed Agents, a beta feature. Advisor models are offered on the Claude API, Claude Platform on AWS and Claude Models on Google Cloud (Anthropic managed), but not on Amazon Bedrock.

**Primary thread.** The thread of the agent that the session runs. It is the only thread able to consult the advisor.

**Subagent.** An agent to which the primary thread delegates a task and whose report it reads. Subagents can't consult the advisor.

**Advisor.** A model, enabled with `{"type": "enabled", "model": "..."}` in the `advisor` setting, that gives the primary thread strategic guidance mid-turn.

**Advisor thread.** The thread on which one consultation runs. It is visible in the session's thread list. Its `agent` field reads `{"type": "advisor", "model": ...}` with the configured model, and its `parent_thread_id` identifies the primary thread.

**Child-thread limit.** A cap of 25 child threads in a session. Although an advisor thread has the primary thread as its parent, it isn't counted against the cap.

**Consultation input.** What the advisor receives each time it is consulted: the primary thread's conversation so far. Because the conversation grows, input tokens per consultation are higher late in a long session than early in it.

**Advisor prompt caching.** Caching on the advisor's side, which the platform applies automatically. The `advisor` setting has just two fields when enabled, `type` and `model`, and nothing about caching is configurable.